**Sent the IRSA token by mistake?**

One pod sends the token found at `AWS_WEB_IDENTITY_TOKEN_FILE` to the Claude API for Workload Identity Federation, and the exchange is refused. That file holds the token injected by IAM roles for service accounts (IRSA), issued for `sts.amazonaws.com` and meant for AWS calls. The federation rule expects `https://api.anthropic.com`. Projecting a second service-account token with `audience: https://api.anthropic.com` fixes it. Among EKS-side causes of failed exchanges, the most common is this mismatch between the rule and the projected token's `aud` claim.